**Q: We have a GitHub App that comments on pull requests. If its bot posts the Claude Approvals rerun command on a fork PR, does that clear the commit so classifier results count?**

No. Claude Approvals can act on `@claude approvals rerun` when it comes from a GitHub App's bot account, and the comment starts an evaluation in which classifiers can run and are billed. What it doesn't do is vouch for a fork's commit.

Until a maintainer (someone with write access) vouches for a fork's commit, no classifier's answer counts, including Code Review's. To vouch, outside observe mode, the maintainer reads the change and comments `@claude approvals rerun` followed by the latest commit's full SHA, as the comment's only text.